Splitting participants into smaller groups takes manual session management when an app is built on Zoom's Video SDK. The reason, according to a warning in the Zoom plugin's Breakout Rooms reference (part of the Claude plugin in `partner-built/zoom-plugin` of anthropics/knowledge-work-plugins), is that native breakout rooms do not exist in that SDK. What it offers in their place goes by the name "Subsessions", and the developer has to manage those sessions by hand.